**Content that arrives whichever provider the server uses**

If your client can't be sure how a self-hosted Claude Managed Agents server reaches the model, avoid passing images and documents as links. Only a server that calls the Claude API directly, without a model gateway, loads a `url` source from a user message; elsewhere the address alone reaches the model. Links from workers fare worse, because the server rejects a worker's tool result that has a `url` source with a `400` error. In user messages, choose a `base64` source, or a `text` source when the content is a document.